A research engineer exported sensor logs into one Excel sheet with 300,000 rows and 20 columns, or 6 million cells. When he asks Claude to work on the whole sheet, the read fails.

The cause is a limit in Office itself. Office reads up to 5,000,000 cells from one range, and a larger read can fail, including a read made for Claude for M365. A single sheet above 5 million cells passes the limit for one Office read, and his sheet is a million cells over.

He should point Claude for M365 at a named sheet and a smaller range and split the job into smaller requests. His workbook also exceeds 5 million total used cells across all sheets, the directional band labeled use at your own risk.